A Kubernetes workload can receive a signed token that states what it is, and so can code running on GitHub Actions, AWS, or Google Cloud. On many platforms the name for this is an OIDC token. After an organization admin sets up Workload Identity Federation (WIF) in the Claude Console, such code can call the Claude API with short-lived tokens. The service that supplies the signed token, and that WIF depends on, is called an identity provider.